**Filtering remote sessions by project in the Compliance API**

Claude Platform's Compliance API calls a session remote when it runs in the cloud, and lists such sessions at `GET /v1/compliance/apps/sessions/remote`. The `project_ids[]` query parameter narrows that list to particular projects. When the endpoint cannot apply the filter, it answers with HTTP 400 and the error type `invalid_request_error`. The causes fall into four groups.

The simplest is a malformed value. The response then reads `project_ids[] holds a value that is not a valid project id.`

The second group concerns the other filters in the request. A project filter needs exactly one `organization_ids[]` value beside it, so neither zero nor two will do, and it cannot share a request with `user_ids[]`. A request with the right shape looks like this:

```text
GET /v1/compliance/apps/sessions/remote?organization_ids[]=ORG_ID&project_ids[]=PROJECT_A&project_ids[]=PROJECT_B
```

Third comes the kind of project. Only projects in the new projects experience are accepted. The ID of a classic project produces a message that begins `project_ids[] does not take this kind of project yet.`

Size is the fourth. The limit is 5,000 sessions, counted across all the named projects together, and a request above it fails.

The last two causes share a remedy. Each session names its project in the `claude_project_id` field, so a client can drop the filter, list the sessions and do the matching itself. For the size limit, naming fewer projects in the request is an alternative. Client-side matching has a cost, however: the list returned without `project_ids[]` leaves out some sessions, so the matched set is not guaranteed to equal what the filter would cover.